**I pay for Claude Pro myself, so I figured I could hook up my work Outlook without involving IT. Can I?**

Only if your IT administrator has already given consent for your tenant. On every Claude plan, including individual ones such as Pro, connecting a work or school account to the Microsoft 365 connector means authenticating with a Microsoft 365 account tied to a Microsoft Entra tenant. A Microsoft Entra Global Administrator must complete a one-time consent process before anyone in that tenant can connect.

Your Claude plan doesn't change this requirement. If the consent hasn't happened yet, ask a Global Administrator at your company or school to complete it, then connect.